Tomás is building routes in Kong so that the marketing department can use Claude in PowerPoint and Word. His gateway speaks Anthropic's own request format, and he wants the exact list of paths to open before he writes any configuration.

For the Claude Office add-ins (Claude for M365), this is `gateway_api_format: anthropic`, the default value of the manifest setting that names the gateway's API format. Two endpoints are required:

```
POST /v1/messages
GET /v1/models
```

`POST /v1/messages` sends messages to Claude and supports both streaming and non-streaming responses, so one path handles both kinds. `GET /v1/models` lists the available models. Tomás needs both routes: the add-in uses the model list at sign-in, and if that request fails, sign-in stops with an error.